**What is `if block.thinking` doing on that `case` line?**

*I'm fairly new to Python's `match` statement. In Anthropic's thinking-with-tools tutorial, one case has an extra condition and the others don't. Why?*

A Claude API response in a tool loop with thinking can hold three kinds of content block: `thinking`, `text` and `tool_use`. The tutorial's Python code branches on `block.type` to print each kind:

```python
for block in response.content:
    match block.type:
        case "thinking" if block.thinking:
            print(f"[thinking] {block.thinking}")
        case "tool_use":
            print(f"[tool_use] {block.input['id']}")
        case "text":
            print(f"[text] {block.text}")
```

The `if block.thinking` part is a guard. The case matches only when the thinking block contains text, so a thinking block without text prints nothing. The `id` key comes from the tutorial's `get_record` tool.